**Q: My agent loop rewrites old messages, regenerates the system prompt and tool list every turn, and sometimes swaps early turns for a summary. Could that explain the 400s I'm seeing from the Claude API?**

It could, if you're using a Claude model with preserved thinking. On those models, three kinds of change each invalidate every later thinking block: editing earlier messages, rebuilding the system prompt or tools, and summarizing earlier turns in place. Your loop does all three, and any one of them is enough. A request with invalidated thinking blocks can get a 400 error. Keep the history append-only, return assistant turns exactly as the API sent them with thinking blocks intact, and use mid-conversation system messages and server-side context management instead of those edits.